**Using Linear in a thread that began before the connector was added**

Someone partway through a conversation with Claude may want a ticket filed after an admin has just connected Linear to Claude Tag. In that ongoing thread, the request should name the service, for example by asking Claude to use Linear for the ticket. Starting a fresh thread removes the need for this step, because new threads pick up the Linear connector automatically.